**Q: Moved from Claude Haiku 4.5 to `claude-sonnet-5-6`, and `output_format` now gives a 400. Fix?**

The `output_format` parameter for structured outputs is deprecated, and on Claude Sonnet 5.6 it returns a 400 error unless the request carries the `structured-outputs-2025-11-13` beta header. Code coming from Claude Sonnet 4.5 or Claude Haiku 4.5 needs this check. Take the value you were passing and put it in `output_config.format` instead.

Some Claude SDKs spell the new location differently:

| SDK language | Name |
|---|---|
| Ruby | `output_config.format_` |
| Java, PHP | `outputConfig.format` |
| C#, Go | `OutputConfig.Format` |

While you're there, review the schema itself, because Claude Sonnet 5.6 rejects most keywords that aren't part of JSON Schema.